**From a product roadmap to a first draft**

Getting a first draft that already sounded like its author took an upload and an invocation in one workflow at Anthropic. The input was a product roadmap, placed in a Claude project. Invoking a skill, meaning a reusable file of instructions that Claude reads for a given task, then yielded the draft in the lawyer's voice. That lawyer was Associate General Counsel Mark Pike, and the skill drew on Claude's analysis of ten memos he had recently written. Anthropic reported this in its article about its legal team published on December 8, 2025.